**How long Claude keeps working on a pull request**

About seven days is how long Claude's follow-up on a pull request can run in Claude Code before it stops on time grounds. This follow-up is the watch that `/steward` starts or that comes after `/ship` reviews your change. When the period is up, the `Stopped watching` line states the cause as `the watch reached its time limit`.